# How to continue with Remote Control when Trusted Devices starts to apply

Remote Control lets a phone, tablet, or browser drive a Claude Code session that runs on your computer. Trusted Devices is a requirement that an organization can enable for Remote Control, and a machine enrolls in it during sign-in. Two messages in Claude Code relate to the requirement taking effect.

## If a session that was already started is affected

The message reads `Trusted devices now required — run /remote-control to start a new session`. Your Remote Control session began when the Trusted Devices requirement did not cover it, and the requirement now applies to you. Your local session keeps going, without Remote Control.

1. Check whether you have set `DISABLE_TELEMETRY` or `DO_NOT_TRACK`. Remote Control has a requirement concerning these two variables, so if either is set, review that requirement before the next step.
2. Go to the Claude Code prompt in your terminal and run `/remote-control`. This starts a new Remote Control session.
3. Open the new session from your phone or browser. It has a different URL from the old one.
4. Be ready for a shorter history, because the phone or browser might not show the conversation's earlier messages.

## If the machine has never enrolled

The message reads `Your organization requires Trusted Devices for Remote Control, but this device is not enrolled`. Trusted Devices is enabled for your organization, and this machine has not enrolled yet. Run this in Claude Code:

```text
/login
```

Enrollment is part of sign-in, so completing the login is what enrolls the machine.